**Q: Our developers also start sessions from Claude Desktop. Does `allowedAdminConsoleOrgUUIDs` affect those, or only Claude Code in the terminal?**

It affects them too, starting with standard Claude Desktop 19.9903.0. On a computer whose managed settings include `allowedAdminConsoleOrgUUIDs`, that version and later ones limit the server-managed settings of any organization missing from the list, for the sessions the app launches. Such a session still receives the restrictions from that organization's settings. What it doesn't receive is the organization's environment variables, OpenTelemetry collector, plugins, or model. If one of your own organizations should keep delivering those, put its ID in the list before developers update to 19.9903.0.